**`thread_continue_in_flight` versus `thread_already_continued`**

`thread_continue_in_flight` and `thread_already_continued` are both 400 errors on Claude message threads (beta), and both follow from the rule that a response `id` can be continued once. The first appears while another continue request from that `id` is still running, usually your own earlier attempt: let it finish and continue from its response `id`, or replay. The second appears once the `id` has been continued: use the thread's latest response `id`, or replay if your client never received that response. Replaying means sending the full conversation in a new create request.